**Summarizing 20,000 characters at a time with Claude Opus 5.6**

To summarize a long legal document in pieces with the Claude API's Python SDK, cut it every 20,000 characters, summarize each slice, and make one final Messages API request that merges the slice summaries. The slicing helper is `chunk_text()`, the per-slice helper is `summarize_document()`, and the function tying them together is `summarize_long_document()`, whose defaults are `model="claude-opus-5-6"` and `max_tokens=16000`. This version abbreviates the prompt wording.

```python
client = anthropic.Anthropic()

def chunk_text(text, chunk_size=20000):
    return [text[i : i + chunk_size] for i in range(0, len(text), chunk_size)]

def summarize_document(text, details_to_extract, model, max_tokens):
    prompt = "Summarize, focusing on:\n" + "\n".join(details_to_extract) + "\n\n" + text
    response = client.messages.create(
        model=model,
        max_tokens=max_tokens,
        messages=[{"role": "user", "content": prompt}],
    )
    return next(block.text for block in response.content if block.type == "text")

def summarize_long_document(
    text, details_to_extract, model="claude-opus-5-6", max_tokens=16000
):
    chunk_summaries = [
        summarize_document(chunk, details_to_extract, model=model, max_tokens=max_tokens)
        for chunk in chunk_text(text)
    ]
    prompt = (
        "Merge into one summary:\n<chunked_summaries>\n"
        + "".join(chunk_summaries)
        + "\n</chunked_summaries>\nFocus on:\n"
        + "\n".join(details_to_extract)
    )
    response = client.messages.create(
        model=model,
        max_tokens=max_tokens,
        messages=[{"role": "user", "content": prompt}],
    )
    return next(block.text for block in response.content if block.type == "text")
```